# Questions and answers: reading Anthropic's prompt caching numbers for the Claude API

Prompt caching lets a request read a repeated prompt prefix at a reduced price. The answers below separate the kinds of evidence behind the measured figures.

**Was the job ever run with caching switched off?**
Yes, on Claude Sonnet 5. A 20-issue triage job cost $3.36 USD per session on average without caching and $0.57 USD with it, so caching removed 83% of the bill.

**Is the Claude Opus 5.5 figure the same kind of result?**
No, it is a re-pricing. Cached sessions at the default effort, `medium`, with the 5-minute cache and no pauses, averaged $1.02 USD. Charging every recorded input token at the input price gives $6.93 USD, for a saving of 85%, or a factor of 6.8.

**Do real agents read that much from the cache?**
Among agent loops that used caching on the first-party API in the 14 days ending August 23, 2026, cache reads made up 84.2% of input tokens at the median and 91.7% at the upper quartile. The top decile stood at 95.9% or more for coding, and at 94.2% to 94.8% for support, research, data and other agents.

**What is typical for coding?**
Counting by organization-day (one organization's usage on one day), about 72% of coding cases read at least 80% of input from the cache. A six-hour sample of coding requests with 25 or more prior tool calls divided into 92% read, 7% write and under 1% uncached.

**How far can small differences between cache settings be trusted?**
Not far. With no pauses, a keep-alive setup, which refreshes the 5-minute cache during idle time, has no extra requests to send and matches the 5-minute setting. The two still landed as much as 23% apart within a single Claude Sonnet 5.5 run, so a few percent across three runs is not a clear effect.